**Straight after setup, what does a new Inference hooks configuration actually send to our server?**

Nothing, until you turn on **Enforce verdicts**. In Inference hooks, a Claude Enterprise feature that holds Claude traffic for an allow or deny verdict from your AI security server, that control gates everything else. While it's off, none of the check switches sends anything.

Once it's on, four switches decide what reaches the server:

- **Check prompts and tool calls** is on by default and sends each prompt.
- **Validate tool calls** is on by default and also sends each tool call.
- **Check files** (beta) is off by default.
- **Send file content** is off by default.

With untouched defaults and enforcement on, your server receives prompts and tool calls but no file frames.